The `agent_with_overrides` type lets a Claude Managed Agents session depart from its agent's stored definition. Five settings can be overridden: `model`, `system`, `tools`, `mcp_servers` and `skills`. The object names the agent by `id` and may include `version`. Its overrides hold for the session being created and for no other. This TypeScript example swaps the system prompt:

```ts
const session = await client.beta.sessions.create({
  agent: {
    type: "agent_with_overrides",
    id: agent.id,
    system: "You review code and list possible bugs.",
  },
  environment_id: environmentId,
});
```